**Reinstalling over the top on Slack Enterprise Grid**

A reinstall over the existing Claude app is how Claude Tag keeps its settings on Slack Enterprise Grid. Installing over the top carries the existing settings over, so the app must not be uninstalled first. The pairing, which links Slack to the Claude organization, survives the reinstall too. A normal reply to an `@Claude` mention afterward means the fix is done. If Claude instead replies that the workspace isn't set up, the pairing needs to be redone.